The Polywhaler plugin for Claude has three Smart Money tools and three Bitcoin forecast tools:

```
get_smart_money_flow
list_smart_money_leaderboard
list_smart_money_trades
get_btc_forecast
list_btc_forecast_history
list_btc_forecast_markets
```

Smart Money refers to wallets ranked by Polywhaler's Smart Money Score, an algorithmic estimate that is not financial advice. The forecast is Polywhaler's hourly Bitcoin price forecast, fitted to Polymarket and Kalshi price markets. All six tools are read only.